Several turns into planning a database migration, an internal engineering assistant has a request declined and hands the conversation to a second Claude model. The developer expected the new model to continue from the first one's working-out, and designed the handoff around that.

The handoff is fallback, used after a classifier refusal, a response with `stop_reason` set to `refusal`. The working-out is the first model's thinking. On Claude Platform, a fallback model usually can't read the thinking that the first model produced, so earlier reasoning usually doesn't carry over.

The migration assistant should be built on the assumption that the second model starts without that reasoning. Its answer also comes from a model that might be less capable. Before shipping, the developer checks Anthropic's Fallback models reference, which says what to send in the retried request.